When a Windows application built on the Zoom Video SDK needs a session recorded and kept in Zoom's cloud storage, with the start and stop triggered from code, the feature it uses is cloud recording. Besides programmatic start and stop, the feature covers two more needs: handling recording consent and notifying the application of recording status. This description comes from the Windows example in the partner-built Zoom plugin in Anthropic's `knowledge-work-plugins` repository.